Claude can already query a parking garage's space-count server, thanks to a firewall rule that admits incoming requests from `160.79.104.0/21`. When the operator adds a nightly report that calls the Claude API directly, the call is blocked. The developer is puzzled, because one of the API's ranges, `160.79.104.0/23`, sits inside the range already allowed.

The overlap is intended. `160.79.104.0/21` is an outbound range, from which Anthropic connects to customer systems. `160.79.104.0/23` is an inbound range, to which customer networks connect. A firewall rule for one direction doesn't cover the other: the incoming rule permits no outgoing connections, and an outgoing rule would admit no incoming requests.

The garage needs rules in both directions. Outgoing rules allow `160.79.104.0/23`, `153.61.224.0/22` and, for IPv6, `2607:6bc0::/48`. Incoming rules allow `160.79.104.0/21` and `153.61.208.0/20`.